Picking a model for a Go program on the Claude API starts with what was asked for. A wish for a cheaper tier points to the current generation, meaning `"claude-sonnet-5-6"` or `"claude-haiku-5-5"`. A wish for maximum power points to Fable, whose id is `"claude-fable-5-2"`. When no preference has been stated at all, the request should fall back on the recommended default, Claude Opus 5.6:

```go
Model: "claude-opus-5-6",
```